**Server tools, the MCP connector and programmatic tool calling with async tools**

Server tools, the MCP connector and programmatic tool calling are each supported with limits alongside async tools in the Claude Messages API. Async tools are tools whose calls can keep running and accept results later. The three features can appear in a request that uses async tools, but the calls that they make can't be async themselves.